**Q: Our agency bought Claude seats. I assume I now have to build tiers and keep credits topped up so people aren't cut off?**

Neither is needed for those seats. When an agency buys seats in Claude for government, Anthropic sets up the seat tiers (the bundles of model access and spend allowance that users sit on), and you don't have to create any. These are called Anthropic-managed tiers.

They don't draw from credits, so people on them keep working even while your billing account has none. In exchange, you have less control over them: you can't delete an Anthropic-managed tier, you can't change what it allows, and its spend limits aren't shown to you.